An IT engineer at a cruise line is building a self-service portal for Claude's Slack setup and wonders which buttons might need a "send to a human" fallback instead of a retry.

The portal runs on the Claude Tag API (beta, Claude Enterprise organizations only), and two refusals from it hand the work to an organization owner in claude.ai:

- `runner_pool_restricted`, status `400`: the request would put a channel or workspace on a restricted runner pool, or take it off one, through `settings.environment_id`.
- `claude_tag_credentials_not_enabled`, status `403`: the request tried to delete a credential from a Claude Tag Bundle, but the organization can't use the credential endpoints.

When the portal finds either value in `error.details.error_code`, it should open a task for an organization owner, who then changes the runner pool or deletes the credential in claude.ai.